Searching biomedical databases one at a time is the approach that Amass sets its product against. The company's alternative is a single knowledge layer for Claude in which entities are linked across sources, and it says this supports richer retrieval, evidence synthesis and scientific reasoning with full source attribution. Amass delivers that layer through the Amass Connector in the Claude marketplace.